A developer behind a recipe-planning app calls Claude Opus 4.6 through Amazon Bedrock's `bedrock-runtime` endpoint. She wants to compare "route anywhere with capacity" against "keep traffic in the United States", and she has been searching the request body for a routing option.

The switch sits in the model ID. Bedrock offers global endpoints, which route dynamically for maximum availability, and regional endpoints (CRIS), which guarantee routing through a specific geography. The prefix selects one:

| Model ID | Routing |
|---|---|
| `global.anthropic.claude-opus-4-6-v1` | Global cross-region inference |
| `us.anthropic.claude-opus-4-6-v1` | US regional endpoint (CRIS) |

Everything else in her request, including `max_tokens` and `messages`, stays the same, so she can store the ID as a configuration value. One cost difference matters for her comparison: regional endpoints carry a 10 percent premium over global ones on Claude 4.5 and later models outside AWS GovCloud.